**Redact a Memory Version (Claude API beta)**

Redact a Memory Version is an operation in the Claude API beta reference that redacts one memory version in a memory store. It is sent as a POST request. The path names the store with `memory_store_id`, names the version with `memory_version_id`, and finishes with the segment `/redact`.

```
POST /anthropic/v1/memory_stores/{memory_store_id}/memory_versions/{memory_version_id}/redact
```